**How can I see that Claude revised a document later in the chat?**

*A user asked for edits to a requirements draft over several turns in claude.ai. What marks those edits in the Compliance API?*

Compare `id` and `version_id` in the `artifacts` arrays that Get chat messages (Claude Enterprise) returns. An artifact is a versioned document, such as code or Markdown, that the assistant generated or updated in that response. When a later assistant turn in the same chat revises it, the `id` (shaped like `claude_artifact_01HqRsTuVwXyZa2BcDeFgH4J`) is unchanged and the revision gets a fresh `version_id` (shaped like `claude_artifact_version_01KmNpQrSt3UvWxYz5AbCdEfG`). Group entries by `id` to follow one document, and treat each distinct `version_id` as one revision. The `version_id` is also the value you use to download that revision.